Raising a Claude model's effort only on difficult turns presumes that difficult turns can be picked out. An application that already knows what type of task a turn involves can use that knowledge directly. Otherwise a classifier can make the call, and any evaluation has to include both the delay it adds and the turns it gets wrong. One of these two deciders is needed to use per-message effort, the Claude API form that changes effort between user turns.